`read_console` and its counterpart `read_network` report nothing older than the moment your browser automation attached to the tab. These optional members of the browser use tool (`browser_toolset_20260801`, a toolset that your application executes for Claude through the Claude API) return console entries and network requests, and entries exist only from that attachment onward. An empty result is therefore inconclusive for a tab that was open beforehand: the tab may have had traffic that predates the attachment.